**Q: In Zoom's web Client View, I'm treating meeting status 4 as "disconnected" since it's the highest number. That's right, isn't it?**

No. Status 4 means reconnecting, and disconnected is status 3. In the Client View of the Zoom Meeting SDK for Web, you monitor connection changes with `ZoomMtg.inMeetingServiceListener` and the `'onMeetingStatus'` event. The Zoom plugin in Anthropic's knowledge-work-plugins repository gives four values for `data.status`: 1 is connecting, 2 is connected, 3 is disconnected and 4 is reconnecting. Its example logs `data.errorCode` when a disconnect happens:

```javascript
ZoomMtg.inMeetingServiceListener('onMeetingStatus', (data) => {
  // status: 1=connecting, 2=connected, 3=disconnected, 4=reconnecting
  if (data.status === 3) {
    console.error('Disconnected:', data.errorCode);
  }
});
```